**Q: What kinds of tools does Anthropic's Customer Support plugin connect to? Full list, please.**

Seven categories. The Customer Support plugin, in the anthropics/knowledge-work-plugins repository on GitHub, gives each category its own placeholder, a name prefixed with two tildes that stands for whichever tool the user connects there:

| Category | Placeholder |
|---|---|
| Chat | `~~chat` |
| Email | `~~email` |
| Cloud storage | `~~cloud storage` |
| Support platform | `~~support platform` |
| CRM | `~~CRM` |
| Knowledge base | `~~knowledge base` |
| Project tracker | `~~project tracker` |

Plugin files use these placeholders in place of product names. The plugin's `CONNECTORS.md` lists all seven, along with the servers included for each category and, for most of them, other options.